**After moving our Claude Platform MCP tunnel to a managed Kubernetes cluster, the proxy fails IP validation on Service addresses. How do I check whether the cluster's addressing is the cause?**

Print the cluster IP of the default `kubernetes` Service:

```bash
kubectl get svc kubernetes -n default -o jsonpath='{.spec.clusterIP}'
```

Some managed distributions allocate the Service CIDR outside RFC1918, while the MCP tunnel proxy (research preview) by default dials only `10.0.0.0/8`, `172.16.0.0/12`, and `192.168.0.0/16`. If the command returns an address outside those ranges, find your cluster's Service CIDR and add it to `upstream.allowed_ips`.

Because that setting replaces the RFC1918 default, keep any private ranges that your other upstream MCP servers rely on in the same list.